**Our cleanup job sometimes loses agent outputs**

*A nightly job on our self-hosted Claude Managed Agents server grabs an agent's files once the session goes idle, then deletes the session. Some reports go missing. What order should it follow?*

Idle doesn't mean stored. A session can go idle before the server has stored its outputs, and deleting the session deletes them. After the agent's turn ends, have the job do this:

1. Wait for the outputs to sync, signaled by a `session.files_synced` event, with a time limit such as 5 minutes.
2. Check for `session.error` events, which report outputs that the server couldn't store.
3. List the files and download them.

Send the `managed-agents-2026-04-01` and `self-hosted-files-2026-12-09` betas. File events are in preview and subject to change. If the wait timed out, confirm that you have every file before deleting.